**Different Claude Desktop 3P settings for a single group**

To let one team's Claude Desktop 3P setup differ from the organization-wide configuration, an administrator overrides only the settings that need to change and attaches them to that group in the Enterprise Admin Console. Any group qualifies, including one synced from the identity provider, but no group can have more than one such override. The **Connection** page has to be saved beforehand. The override is a permission policy, created with **Add permission policy** under **Organization settings > People > Permission policies**.